**Skills section missing or greyed out in Claude**

Greyed-out skills, or no visible Skills section at all, can point to one disabled capability that skills (knowledge and workflow packages) can't work without. Team and Enterprise members should ask their organization's Owner, since the control is in the "Policy" tab of Organization settings > Plugins & skills. People on Free, Pro, Max, or Ultra can turn it on themselves under Settings > Capabilities. The capability to look for is code execution.